**The three paths after drafting a Claude prompt**

The three paths after drafting a prompt are the options a developer typically faces once a prompt for Claude is written. Option 1 is to test it once and decide it is good enough. Option 2 is to test it a few times and tweak it for a corner case or two. Option 3 is to run it through an evaluation pipeline, meaning automated testing that scores the prompt, and then iterate on it based on objective data.